The developer of a research assistant keeps tool descriptions in a registry, already in the shape used for the Messages API `tools` array. Before introducing some of them partway through a session, she starts writing a converter, expecting a different format.

No converter is needed. Under Claude Platform's `inline-tools-2026-09-15` beta, on models such as `claude-opus-5-6`, a `tool_addition` block in a `role: "system"` message holds a `tool` object of type `tool_definition`. Its `definition` field is an ordinary `tools` entry, so a registry item goes there directly.

The entry can be a custom tool or an Anthropic-defined client or server tool, and it keeps its usual configuration, including `cache_control` and `defer_loading`. Computer use and browser use are excluded during the beta and must be declared in `tools`.